**I wanted a chart of Managed Agents webhooks broken down by kind, but it shows one giant bar labeled "event". What did I group by wrong?**

You grouped by the envelope's outer `type`, which is simply `"event"` and says nothing about what happened. In Claude Managed Agents webhooks, the meaningful value is nested in `data.type`, for example `"session.status_idled"` or `"session.status_terminated"`. Use it for the chart, and for any routing in your handler. With the Python SDK inside a Flask route:

```python
event = client.beta.webhooks.unwrap(
    request.get_data(as_text=True),
    headers=dict(request.headers),
)
kind = event.data.type  # e.g. "session.status_idled"
```

An endpoint receives only the `data.type` values it is subscribed to, so those are the only bars you can expect.